**Q: Anything in the Bloomberg Law plugin for Claude about costs or predicting outcomes? Exact tool names, please.**

Three of the 17 tools that the Bloomberg Law plugin lists in the Claude marketplace fit that description. Two are cost tools: `BLAW__docket_get_docket_cost`, named for a docket (a court's record of a case), and `BLAW__docket_get_pleading_cost`, named for a pleading. The third is an outcome prediction tool, `BLAW__docket_get_outcome_prediction`. All three names start with `BLAW__docket_get_`. They are part of the plugin's connection between Claude and Bloomberg Law MCP, which gives access to federal and state court dockets.